**First message, before the text**

Two ordering checks apply when building a continue request on a Claude Messages API message thread after an async tool call has produced something new. Is that result in the first message of the request? Does it come before all text within that message? Missing either one can cause a 404 error or the `unexpected tool_use_id` error. These placement rules apply to what async tools call a late result.